The `print-credentials` subcommand of `ant auth`, given the `--access-token` flag, is how you renew a sign-in token that the Anthropic Ruby SDK uses for Claude API requests:

```bash
ant auth print-credentials --access-token > /dev/null
```

Renewal happens when the stored token has already expired or has 2 minutes or less to live, and the replacement is saved. Sending the output to `/dev/null` stops the token from appearing in the terminal or in logs. The command is needed because the SDK never renews the token that `ant auth login` stored. Once that token expires, requests end in an authentication error.